After you connect GitHub through the browser, a Claude Code cloud session can clone any public repository. Private repositories take one more step, repeated for every GitHub account or organization that owns them, and it may need approval from a GitHub organization owner. You can put it off by choosing the **Skip** button when claude.ai/code prompts you, then complete it before working in private code. The step is installing the Claude GitHub App.